**Q: Isn't the Claude Sonnet 5.5 system card only a collection of safety test results? I was going to skip it, since what interests me is what was decided about deploying the model.**

Don't skip it, because it covers your topic too. The system card for Claude Sonnet 5.5 has two subjects. One is the safety evaluations you already expected. The other is the deployment decisions made for Claude Sonnet 5.5, which the card records alongside those evaluations.

You can read it at https://www.anthropic.com/document/claude-sonnet-5-5-system-card. If someone on your team asks both how Claude Sonnet 5.5 was evaluated for safety and what was decided about its deployment, that one link answers both questions.